**SDK version for the Skills cookbook**

The Skills cookbook in anthropics/claude-cookbooks needs version 2.0.0 or later of the Anthropic Python SDK. Its CLAUDE.md gives one command to install a suitable version and another to print the version currently installed:

```bash
pip install "anthropic>=2.0.0"
python -c "import anthropic; print(f'SDK Version: {anthropic.__version__}')"
```

Anyone who upgrades the SDK must restart the Jupyter kernel after installation.